**`workspace:developer` for the operator's federation rule**

`workspace:developer` is the default scope of the federation rule that lets your back end call the Claude API as an operator service account, the account that bills customers in Linked billing (beta). Keep that default. The back end needs it to create user profiles, check whether customers are linked, and unlink them. Don't add `org:admin` to the rule, since that scope covers the whole Admin API.